The product launch is over, and Ingrid, a project manager at a bicycle maker, wants the launch channel in Slack to stop using the set of repository and plugin access arranged for it. Other channels should keep that set.

Detach Bundle in the beta Claude Tag organization API removes a single attachment. A Bundle is the set of grants, and a Bundle Target is its attachment to one Slack channel or Slack workspace. The request names both:

```
DELETE /v1/organizations/claude_tag/bundles/{bundle_id}/targets/{target_id}
```

Ingrid can find the right attachment with List Bundle Targets, `GET /v1/organizations/claude_tag/bundles/{bundle_id}/targets`. If she sends the detach a second time, it returns 404. Get Bundle Target also returns 404 for a Bundle Target that was detached. If the same Bundle is attached to the whole workspace, that attachment makes it usable in every channel there, including hers.